**`Could not resolve host` in the Claude Code installer**

`Could not resolve host`, or a connection timeout, from the Claude Code installer means the connection failed. The same is true when the connectivity check, `curl -sI https://downloads.claude.ai/claude-code-releases/latest` (`curl.exe` in Windows PowerShell), prints nothing at all. Three causes are worth checking:

- A corporate firewall or proxy is blocking `downloads.claude.ai`, the host the installer downloads from.
- Regional network restrictions apply, in which case try a VPN or an alternative network.
- There is a TLS/SSL issue.